Leftover spreadsheets from one reporter's election analysis keep showing up in the next reporter's job at a newsroom's data desk. The team clears the folder by hand between runs and would prefer a clean box per job.

Their Claude Managed Agents (beta) setup uses plain `ant beta:worker poll`, the `ant` CLI command that claims work items for a `self_hosted` environment. Without `--on-work`, it runs every session and its tools in process.

Giving each session its own sandbox takes two changes. First, pass the poller a script that starts a sandbox:

```bash
ant beta:worker poll --on-work ./start-sandbox.sh
```

The poller now calls that script for each claimed work item instead of running tools itself. Second, make this command the sandbox's entrypoint:

```bash
ant beta:worker run
```

It handles one claimed session and exits.